`comps-spreader` and the orchestrator form the middle tier of the three-tier isolation in the `market-researcher` managed-agent template, published in Anthropic's anthropics/financial-services repository. Neither of them touches untrusted documents such as third-party reports and issuer materials. The tier has four tools, `Read`, `Grep`, `Glob` and `Agent`, and it has connectors to CapIQ and FactSet, both of which are read-only.